Henrik manages a corporate training team and wants to gather what people say about their Zoom sessions into one report. The engineer helping him finds several similar-sounding API calls and has to match each one to its permission.

The granular scopes reference in the partner-built Zoom plugin, found in Anthropic's knowledge-work-plugins repository, lists a separate OAuth scope (permission string) for each dashboard feedback endpoint:

| Endpoint | Scope |
|---|---|
| List client meeting satisfaction | `dashboard:read:meeting_survey` |
| Get zoom meetings client feedback | `dashboard:read:meeting_feedback` |
| List Zoom meetings client feedback | `dashboard:read:list_meetings_feedback` |
| Get post meeting feedback | `dashboard:read:post_meeting_feedback` |
| Get post webinar feedback | `dashboard:read:post_webinar_feedback` |

Each takes the `:admin` or `:master` suffix, as in `dashboard:read:post_webinar_feedback:admin`. The satisfaction endpoint is the least obvious match, because its scope uses the word `survey` rather than `satisfaction`.